Ten seconds is the margin by which a cached Zoom token leaves Redis ahead of its real expiration in this example, because its time to live is set to `expires_in - 10`:

```javascript
// Cache with TTL (10 second buffer before actual expiration)
await client.setex('zoom_s2s_token', response.data.expires_in - 10, token);
```

A new token is requested and written only when the key `zoom_s2s_token` is missing, and the cache is always checked first. The function doing this is `getZoomToken()`, from "Backend Automation with Server-to-Server OAuth" in the Zoom plugin for Claude.